**Memo to a new teammate: working with the Claude Tag API**

Welcome aboard. You'll be maintaining our Python tooling for Claude Tag in Slack, and these points will save you some searching.

The API is a beta that only Claude Enterprise organizations can use. Its beta header is `experimental-claude-tag-2026-10-21`. In the Python SDK, look under `client.beta.organization.claude_tag`, where `slack_channels` and `slack_workspaces` are the two Slack resources.

Tickets will reach you with Slack's IDs, and the API uses IDs of its own. Translate first: filter List Slack Channels or List Slack Workspaces by the Slack IDs, and read the API ID from the match. A channel's ID starts with `slch_` and goes to Get Slack Channel. A workspace's ID starts with `slws_` and goes to Get Slack Workspace.

Don't expect List Slack Channels to mirror the Slack sidebar. It holds only channels that are set up, meaning that Claude Tag has a settings record for them. When someone wants every channel in a workspace, ask Slack.

Workspaces have a narrow lifecycle in this API. A workspace is set up when an organization owner connects it in claude.ai. One that we own but that isn't set up yet gets there in one of two ways: Claude's first use in it, or our first Set Up Slack Channel request for a channel inside it. You won't find another endpoint that sets up a workspace, and none removes one.

When a request returns `404`, resist diagnosing it from the status alone. A channel or workspace that our organization doesn't own gives the same response as one that doesn't exist.